The Allow once / Deny card is a Claude Tag feature listed in the Claude Code 2.1.300 changelog. It appears privately in a Slack thread when a connector action needs the user's approval, so Claude asks instead of refusing. Other people in the thread see only that Claude is waiting on that user.